**A mismatch that carries no JSON-RPC error code**

A `resources/read` call can succeed and still return a skill file whose size or digest differs from the entry, or whose frontmatter or manifest membership does not agree with it. The host is the party that detects the problem. It discards the content and fetches a fresh skill entry. The MCP Skills extension classifies these cases as verification failures and keeps them separate from protocol errors such as `-32602` and `-32603`.